**How to request project document metadata with curl**

These steps call Get project document metadata, a compliance endpoint of the Claude API, from a shell.

1. Put the document's ID in a variable. The endpoint has a single path parameter, `document_id`, a string holding the document's tagged ID. A tagged ID for a project document looks like `claude_proj_doc_abc123`.

```bash
DOCUMENT_ID=claude_proj_doc_abc123
```

2. Make your compliance API key available in the environment variable `ANTHROPIC_COMPLIANCE_API_KEY`.

3. Send a GET request to `/v1/compliance/apps/projects/documents/{document_id}/metadata` on `api.anthropic.com`:

```bash
curl https://api.anthropic.com/v1/compliance/apps/projects/documents/$DOCUMENT_ID/metadata \
    -H 'anthropic-version: 2026-10-21' \
    -H "Authorization: Bearer $ANTHROPIC_COMPLIANCE_API_KEY"
```

4. Check the headers. Two are defined for this endpoint: `anthropic-version`, a string, and `x-api-key`, a string that is optional. The command above sets `anthropic-version` to `2026-10-21`, omits `x-api-key`, and passes the compliance API key as a Bearer token in the `Authorization` header. Keep the double quotes around that header so the shell expands the variable.

5. Read the JSON that comes back with status 200. Expect the fields `id`, `claude_project_id`, `created_at`, `filename`, `md5`, `mime_type`, `size_bytes` and `user`. The document's text is not among them, since this call returns metadata only.